**The Resumable Messages loop**

One resume is not always the last step in Resumable Messages, the Claude API beta that continues paused turns with a resumption token. A resuming request can itself pause. When the output is large relative to `max_tokens` or the server timeout, several resuming requests may be needed. On every round the application adds the newly completed blocks to what it sends back and uses the new token from the latest response.